# How to Start Using the AWS Serverless Plugin for Claude

The AWS Serverless plugin lets a developer build, deploy, test and debug serverless applications on AWS from the editor, and its scope includes designing them too. These steps follow its marketplace listing.

**Step 1: Meet the two requirements.** You need AWS CLI credentials, and SAM CLI must be installed. The plugin requires both.

**Step 2: Get the plugin.** It appears in the Claude plugin marketplace under the name AWS Serverless, at claude.com/marketplace/plugins/aws-serverless.

**Step 3: Decide whether the defaults suit you.** If you state no preference, the plugin works in TypeScript and uses CDK. Python, JavaScript, CloudFormation and SAM are supported as well, and you get them by asking.

**Step 4: Describe the task.** The plugin's skills, its specialized units for different kinds of serverless work, activate automatically based on context. You write what you want done in ordinary language. The listing suggests five prompts to try:

- "Create a new Lambda function triggered by an SQS queue"
- "Deploy my serverless app using SAM"
- "Set up an EventBridge rule to route events to my Lambda"
- "Build a durable function workflow with retry and checkpoint logic"
- "Help me debug cold starts in my Lambda function"

The second prompt shows Step 3 in practice, because it names SAM where the plugin would otherwise default to CDK. A request that names Python or JavaScript replaces the TypeScript default in the same way.